**Questions and answers: routines in Claude Tag**

**What is a routine?**
It is standing work for Claude. In a direct message (DM) with Claude Tag, you state once when Claude should post and what the post should contain.

**Does the request have to be repeated each day?**
No. A morning prep routine, for instance, keeps posting until you change it or stop it.

**What goes into a meeting prep note?**
Every meeting on that day's calendar gets its own note in the DM each morning. Claude builds it from the event itself, your documents, and the email and Slack threads you have had with the attendees.

**Is the content of a prep note fixed?**
It is not. You can ask for whatever you want to know before a meeting when you describe the routine.

**Can one DM hold more than one routine?**
Yes. A second routine alongside meeting prep can produce a Monday list: Claude goes through your calendar, deadlines and open threads on Monday morning and reports which items are at risk and why. A Friday recap can run in the same DM too.

**How can a colleague read these posts?**
Your DM is readable by you alone, so a colleague cannot follow along there. Run the same routines in a channel that has only you and Claude in it, then invite the person who should see the posts. In that channel, Claude asks permission before using your calendar, email or documents, accesses them as you, and lets you preview its post.